# Support desk guide for "Sign in with Claude" tickets

Use these replies for an app that offers Sign in with Claude. The feature is a Beta Service, so its behavior can change.

**"It said my sign-in didn't complete, but I never declined."**
That can be accurate. After the approval page, `auth.claude.com` sends the browser back to our redirect URI with `iss` and `state`. An approval adds a one-time `code`. A decline adds `error=access_denied` and an `error_description` like `the user declined the request`. The same `access_denied` value also arrives when someone can't approve the request, so our app stops on any `error` and words the message neutrally. Never tell a customer that they declined.

**"Why did I have to log in to my old account? I was already logged in."**
We identify returning users by `sub`, a claim in the ID token that Anthropic signs. This customer's `sub` was new, and an account already had their email address, which we can check because we request the `email` scope. The token's `email_verified` claim was absent, so one login is required as proof of ownership, whatever the browser's current login. Logging in to a different account links nothing.

**"My colleague wasn't asked to log in."**
Their token had `email_verified` set to `true`, so the matching account was used directly. The claim is only ever `true` or absent.

**"I was shown your terms and privacy policy."**
Neither the `sub` nor the address matched an account. We present both documents before we create one.

**"I signed in on your test site, and production didn't recognize me."**
The lookup uses `sub`, and `sub` is stable only within a single OAuth app. Our test and production apps each receive their own value for the same person.